Six weeks into a training plan, a fitness app needs its coach on Claude Fable 5.2 to stop suggesting running and switch to swimming. The developer assumes only the top-level system prompt carries enough weight, so the app rewrites it and accepts losing the coach's earlier reasoning.

That trade is unnecessary on the Claude API. Under preserved thinking, each `thinking` block is checked against the system prompt, tools and messages before it, so rewriting `system` invalidates those blocks. An appended `role: "system"` message carries system-prompt authority, making it as strong as a re-rendered prompt, and it invalidates nothing:

```json
{"role": "system", "content": "Plan swimming sessions only from now on."}
```

Place it after a user message; a plain one needs no beta on Claude Fable 5.2. It joins the record that later thinking blocks are checked against, so persist it with the transcript and replay it unchanged.